**Which value makes a stable join key?**

A seafood distributor's analyst wants to join Claude Enterprise upload records to a lookup sheet of the company's Microsoft classification names, and must pick a column that always exists.

The Compliance API returns Microsoft Purview sensitivity labels, in beta for Claude Enterprise organizations, as entries in the `labels` array of `purview_sensitivity_labels`:

```json
{
  "label_id": "1e5447a7-0548-4856-b1af-4c253c3ad016",
  "entra_tenant_id": "f44a5b26-9898-45b5-9cf1-e62a1a758d3c",
  "set_at": "2026-09-30T14:02:11Z",
  "has_protection": false
}
```

Every entry has `label_id`, the label's GUID, so that is the key. The fields `entra_tenant_id`, `set_at`, `has_protection` and `label_name` can be `null` or absent. `label_name` is the name stored in the file, and it can differ from the display name in Purview. To fill the lookup sheet, the analyst lists the organization's labels in Microsoft Purview and maps each `label_id` to its display name.